**Duplicate avatar reference in QuickDesign**

Passing the avatar twice, once as `@Image1` and again as `@Image2`, appears first on the QuickDesign skill's list of common multi-reference mistakes for nano-banana-2 and Seedance 2.0 R2V (reference-to-video). The duplicate is usually added in the belief that it strengthens identity. The skill says it does not and that it only confuses the model. One identity reference is enough.